Custom classifiers are not part of Enterprise Frontier Safeguards (EFS), the beta offering that gives eligible organizations Zero Data Retention with Claude's most capable models. You cannot add a classifier of your own to EFS. Traffic is checked by Anthropic's automated safety monitoring, which looks for patterns of misuse across many requests. With EFS, that monitoring analyzes data stored in your cloud account, and your team's role is to review any findings.